**Schannel inside the Anthropic Sandbox Runtime (srt) Windows sandbox**

Schannel, the TLS stack of the Windows operating system, does not work inside the alpha Windows sandbox of Anthropic Sandbox Runtime (srt). Windows does not hand TLS credentials to a restricted token, so clients relying on it cannot complete an HTTPS handshake. Affected tools are `System32\curl.exe`, PowerShell `Invoke-WebRequest` and `Invoke-RestMethod`, .NET `HttpClient` (and with it `dotnet restore` and NuGet), `winget`, and anything else built on WinHTTP, WinINet or Schannel. That last group covers git with `http.sslBackend=schannel` and cargo, whose bundled libcurl uses Schannel on Windows. No workaround exists inside the sandbox; such tools have to be run outside it.